**Can I deploy the M365 entry first and fill in the IDs later?**

*New to this. Our Entra administrator hasn't sent me the app's client ID yet. Can I roll out the local Microsoft 365 connector entry to Claude Desktop on 3P now, so people at least see it in settings?*

They won't see it. Claude Desktop rejects the connector's managed configuration entry during parsing if either `tenantId` or `clientId` is missing, and a rejected entry doesn't appear in settings. Both values need to be in the entry. If your administrator registers the app with the command under **Create the Microsoft Entra app with a command**, it prints the tenant ID and the client ID. Use an app dedicated to local mode, not the remote connector's desktop client app. A dropped entry is named in `main.log`.